An account executive at a reseller has just found a promising customer and wants to register the deal with the vendor whose product she sells. She also wants to check her payouts and see where her certifications stand. The EULER plugin for Claude is meant for partners like her as well as for the people who run partner programs. EULER's listing in the Claude marketplace says that partners "can register deals and access live data across their pipeline, enablement, certifications, payouts and more." By the listing's account, she can register the new deal with Claude and then ask about her pipeline, her enablement, her certifications and her payouts, with the data described as live. The plugin is added from its marketplace page with Add to Claude.